Kenji's nightly job load-tests an MCP server and saves every call to a file. One morning the log shows a complete latency summary, yet the job is marked as failed with exit code `1`.

That pattern matches a documented behavior of the MCP Inspector CLI. In a `--load` run, `--output <path>` writes one NDJSON line per measured call, and when that file can't be written, the Inspector prints the summary first and then exits `1` with `output_write_failed`. Kenji still has the summary on stdout, and the thing to fix is the output path.

While editing the command, he should leave out `--output-format`, because the CLI refuses that flag together with `--load`. A working form looks like this:

```bash
mcp-inspector --cli <server> --method tools/call --tool-name search \
  --load --load-duration 30 --output calls.ndjson
```